**Replayed thinking blocks plus a shorter tool list**

Two conditions combine to cause this failure in the Claude Messages API: the request sends earlier thinking blocks back, and the beta advisor tool (`advisor_20260301`) that was present in previous turns is now missing from `tools`. The result can be a 400 error. An application can meet both conditions when it drops the advisor after hitting a client-side call budget. The remedy is a single setting, `prefix_mismatch_behavior`, given the value `"drop_block"`.